**Choosing Between AppTweak's Two AI Plugins**

AppTweak offers two AI plugins with similar names, and they are meant for different kinds of work. The distinction is laid out by apptweak-api-guidance, a component that ships inside the AppTweak API plugin on the Claude marketplace. That component describes both plugins and explains when each is the one to use.

*If the work is building on the AppTweak API,* the matching plugin is AppTweak API. It is aimed at developers. From a coding agent, it lets them explore the AppTweak API documentation and execute API requests. A programmer who wants to read how the API works and then try a request while writing code falls into this case.

*If the work is analyzing AppTweak data interactively,* the matching plugin is the one called simply AppTweak. The guidance component characterizes it as the plugin for interactive analysis of AppTweak data, which is a different task from developing against the API.

A short test separates the two:

| Goal | Plugin |
|---|---|
| Develop on the AppTweak API | AppTweak API |
| Interactively analyze AppTweak data | AppTweak |

Someone who chooses AppTweak API receives two things: the AppTweak API MCP, whose connection goes to app.apptweak.com, and apptweak-api-guidance itself. AppTweak is the maker of the plugin.